At a software company that uses Okta, the administrator registered one return address with a specific port number. The desktop app picks a different port at each login, so the addresses don't line up.

The fix is `redirectPort`, an integer attribute of `inferenceVertexWorkforceOidc` (since version 1.10628.0), which configures Workforce Identity sign-in in Claude Desktop on 3P with Google Cloud's Agent Platform (formerly Vertex AI). It fixes the loopback port for the sign-in redirect. When it is unset, the app uses a free port each time.

Okta requires an exact port match, so she sets `redirectPort` and registers the same number at Okta as `http://127.0.0.1:<port>/callback`. If `redirectHost` is `localhost`, the URI is `http://localhost:<port>/callback` instead. Organizations on Microsoft Entra ID leave `redirectPort` unset, because Entra ID accepts any loopback port.